**Matching the Monitor tool's shell commands in Claude Code hooks**

Hook authors can target shell commands run through the Monitor tool in the same way they target commands run through Bash. For Bash, the `if` condition looks like this:

```
Bash(tail *)
```

Claude Code 2.1.314 changed hook `if` conditions so that the counterpart for Monitor matches that tool's shell commands:

```
Monitor(tail *)
```